**Code review: joining Claude Code tool events to API requests and hook records**

The Python function under review processes Claude Code's exported OpenTelemetry events, each loaded as a dictionary of attributes.

```python
def link(tool_results, api_requests, hook_records):
    by_req = {e["client_request_id"]: e for e in api_requests}
    for t in tool_results:
        if t["decision_type"] == "reject":
            continue
        api = by_req[t["request_id"]]
        hook = hook_records[t["tool_name"]]
        yield t, api, hook
```

**Wrong key on the API side.** `claude_code.api_request`, logged for API responses, carries two IDs along with `model`, `duration_ms`, `cost_usd` and the integer `cost_usd_micros` (millionths of a dollar). `client_request_id` is a UUID made by the client and sent as the `x-client-request-id` header. The tool event's `request_id` joins to the API event's `request_id`.

**Unsafe lookup.** `request_id` reaches `claude_code.tool_result` only on v2.1.310 or later. It points to the response containing the call or the Code Mode code that made it, and it is omitted if that response had no ID or no response contained the call or its code.

**Dead branch.** A rejected call yields no tool result, so `decision_type` is always `"accept"`. Likewise `decision_source` here is limited to `"config"`, `"hook"`, `"user_permanent"` and `"user_temporary"`, never `"user_abort"` or `"user_reject"`.

**Ambiguous hook match.** Many calls share a tool name. `tool_use_id` is unique per invocation and equals the value hooks receive, so hook records should be stored under it.

```python
def link(tool_results, api_requests, hook_records):
    by_req = {e["request_id"]: e for e in api_requests if "request_id" in e}
    for t in tool_results:
        api = by_req.get(t.get("request_id"))
        hook = hook_records.get(t["tool_use_id"])
        yield t, api, hook
```